Someone using Claude Code who needs to connect Spark in Oracle AI Data Platform Workbench to a data source can find a set of connector skills built for that job. The skills come packaged as a single plugin in the Claude plugin marketplace on claude.com, and its name is Oracle AI Data Platform Workbench Spark Connectors.